**Program owner and Center of Excellence for Claude Enterprise**

A program owner and a Center of Excellence are two ways to build internal ownership of a Claude Enterprise deployment. Anthropic recommends designating a program owner, and it suggests considering a Center of Excellence in addition. The Center of Excellence is meant to be lightweight, and its job is to curate prompts, Skills, and playbooks. Skills are folders of instructions, scripts, and resources that Claude loads dynamically to improve performance on specialized tasks.